**Refusing clearly when the calling app can't send the file**

Daniel's recruiting platform has a Claude connector with a tool that stores résumés. Sometimes a call describes a résumé, but the calling app has no way to deliver it. He wants a proper error before the tool does any work.

With the experimental File Uploads and Downloads extension (expect breaking changes), a Python server on `mcp` 2.3.0 raises `MCPError` with code `-32021`. Three conditions must hold together: the call doesn't declare upload support, the file's `size` is above 0, and the file has no `data`.

```python
from mcp.shared.exceptions import MCPError

FILES = "io.modelcontextprotocol/files"

def check_upload(params, declared):
    file = params.arguments.get("file", {})
    can_upload = isinstance(declared.get("upload"), dict)
    if not can_upload and file["size"] > 0 and "data" not in file:
        raise MCPError(
            -32021,
            "This app can't send files to this connector, so the tool didn't run.",
            {"requiredCapabilities": {"extensions": {FILES: {"upload": {}}}}},
        )
```

Here `declared` holds the call's settings for the extension. The `requiredCapabilities` data names the missing capability.